**Q: One variant in my Claude API eval hit a bunch of 429s and now its latency looks awful. Is it really slower?**

Possibly not. If your timer wraps the whole retry loop, whichever variant ran into more transient errors will look slower regardless of the model's speed. The model-latency column should time the final successful request only. Four things stay out of it: client-side retries, backoff sleeps, local queueing behind a semaphore (the concurrency limiter in your runner), and post-processing. If end-to-end time is useful to you, record total wall-clock as a separate column. Recording the attempt count per row also helps, because it lets you exclude retries from latency.